The cloud browser in Claude runs on Anthropic's servers, and Claude can see what a user enters after the user takes control of it. Anthropic tries to hide four kinds of input from Claude: passwords, card numbers, card security codes, and one-time codes. Whether the hiding works depends on how the website is built, so users shouldn't rely on it. The cloud browser is in beta, rolling out gradually on Pro, Max, and Ultra plans.